Role-based bundles of Agent Skills group Skills by organizational role, and three examples show the pattern. A Sales team bundle covers CRM operations, pipeline reporting, and proposal generation. An Engineering bundle covers code review, deployment workflows, and incident response. A Finance bundle covers report generation, data validation, and audit preparation. In each case the bundle is limited to what that role uses in its daily work.